**Q: Is there any downside to interrupting a busy agent just so I can reconfigure it? I'm writing a helper that does this automatically.**

There can be. Claude Managed Agents (beta) accepts an agent configuration update only when the session is `idle`. For a `running` session, your helper should send a `user.interrupt` event by itself, wait until the status is `idle`, and then update.

The cost appears with async tools. Such a session can remain `running` while the agent does nothing except wait, and interrupting it ends the work that the agent is waiting for. An automatic helper could therefore cut off something you needed. Also handle a 400 error: if a workflow run is open, the update fails even after the interrupt, because an interrupt doesn't end a run.